**The two Claude Tag setup events**

`ccr_agent_created` and `ccr_agent_slack_binding_created` are the Activity Feed's setup events for Claude Tag. The first marks a Slack channel or workspace being set up, and the second marks it being set up and tied to its Slack IDs. A request to the Claude Tag API (beta, Claude Enterprise only) that sets a channel up records both. So does a request that returns a channel setup error, because it set the channel up first.